**Carrying trust across a change of signer**

Each checkpoint of the beta Access Transparency transparency log commits to the entire history. So after the signing key changes, all prior entries are covered by two results together: a verified new-key checkpoint, and a verified consistency proof that reaches it from the checkpoint you saved. Getting the new key differs by design. A locally cached key set is refreshed when an unfamiliar key hash turns up, whereas pinned fingerprints must be updated, with the switch date, ahead of the rotation.